**A reminder effectively sets the moment of the consult**

Tell an executor model at turn 2 that it has not yet consulted the advisor, and it will most likely do so right then. Anthropic observed this with Claude's advisor tool (beta, Messages API), where Sonnet executors called the stronger advisor model at once in 74 percent of reminded attempts. An early call may be the consequence, so collect data on your executor's natural first-call turn beforehand. The reminder in question is the mid-conversation nudge.